**New to Claude Enterprise. People keep mentioning "Skills". Is that just a fancy name for a saved prompt?**

A Skill is more than a single saved prompt. Skills are folders that contain instructions, scripts and resources. Claude loads them dynamically to improve its performance on specialized tasks.

Two parts of that definition separate a Skill from a prompt you keep in a note. First, the contents go beyond written instructions, since the folder can also carry scripts and supporting resources. Second, Claude does the loading, and it does so dynamically. Skills are one of the key enterprise features worth making sure users understand, together with Projects, Artifacts and Enterprise Search.